**Worked example: a lesson and a first project in AI School by MakeBox**

This example follows an imagined learner using AI School by MakeBox, a plugin in the Claude marketplace. It maps each request to the component that the plugin's listing describes for it. The plugin includes a connection named Makebox AI School, which connects to school.makebox.ai.

1. **Asking for the next step.** The learner asks what the next step is. That request is one of the stated uses of `lesson-navigator`, the component that finds the school's lessons, opens them and works through them.

2. **Asking for practice.** Partway through, the learner wants an exercise. Exercises are also among the requests that `lesson-navigator` is meant for.

3. **Finishing the lesson.** The learner asks to mark the lesson done. Here the order matters: `lesson-navigator` records completion only once the learner has confirmed it.

4. **Setting up a project.** With the lesson complete, the learner wants a folder for an AI project of their own. This moves the work to `project-starter`, which helps with a project structure written in Markdown and with prompts from the school that the learner can copy.

5. **Writing a project file.** The learner then asks for help with an AGENTS.md file. Writing that file is another task the listing names for `project-starter`.

Steps one to three stay with `lesson-navigator`, and steps four and five belong to `project-starter`.